Before starting deep debugging on a Zoom Video SDK integration for macOS, a developer can run a short preflight pass over the basics: integration surface, credentials, lifecycle order, event handling and cleanup. The partner-built Zoom plugin for Claude supplies a document for that pass. It lives in Anthropic's GitHub repository knowledge-work-plugins, at `skills/video-sdk/macos/RUNBOOK.md` within the plugin directory, and its title is the Video SDK macOS 5-Minute Preflight Runbook.